`anthropic.tools.browser` is the Anthropic Python SDK module that holds the helper types for a custom driver, the class that operates a browser for Claude's browser use tool (toolset class in beta). It exports the result, state, and context types. `ToolError` sits one level up in `anthropic.tools`, while the per-action input types and the tab entry type live in `anthropic.types.beta`.

```python
from anthropic.tools import ToolError
from anthropic.tools.browser import (
    BetaBrowserNavigateResult,
    BetaBrowserState,
    BetaScreenshotResult,
    BetaToolsetCallContext,
    BetaURLContext,
)
from anthropic.types.beta import (
    BetaBrowserLeftClickInput,
    BetaBrowserNavigateInput,
    BetaBrowserScreenshotInput,
    BetaBrowserStateTabEntryParam,
)
```